**Troubleshooting: no Claude API spans in your observability platform**

Claude API tracing with OpenTelemetry sends a span for each model request and each tool use that the API runs. The spans go to a *destination*, which is a saved OTLP endpoint plus the credentials for it. When nothing shows up, work through these checks.

First, confirm coverage. The workspace that made the request needs a destination that covers it, and that destination must be enabled. If coverage began only moments ago, wait: the first spans from a newly covered workspace can need up to a minute to appear.

Next, inspect the request itself. A W3C `traceparent` header carries trace context, including a sampled flag. When a request arrives with that flag off, the Claude API emits no span for it. A correctly configured destination can therefore stay silent for those requests.

Then open the OpenTelemetry settings in the Claude Console and read the **Delivery** column. A state of **Failing** means the last delivery failed, and hovering over the word displays the last error. A state of **Disabled** means the destination receives no spans, and hovering over it gives the reason.

A different symptom is spans that arrive but hold no prompts or responses, although the destination's content mode is **Full content**. One possible cause lies outside the destination's settings: your organization might have a HIPAA or FERPA data-handling restriction with Anthropic.